**Passing Zoom's challenge for a new webhook subscription**

A new Zoom webhook subscription requires the receiving endpoint to answer a URL validation challenge. The request carries a token at `req.body.payload.plainToken`. The endpoint sends back JSON that echoes the token as `plainToken` and adds `encryptedToken`, which is the token hashed with HMAC-SHA256 under the webhook secret and encoded in hex. The challenge is recognized by its event name:

```javascript
if (req.body.event === 'endpoint.url_validation') {
  return handleUrlValidation(req, res, WEBHOOK_SECRET);
}
```

In the partner-built Zoom plugin from anthropics/knowledge-work-plugins, the function `handleUrlValidation` in the "Meeting Details with Event Subscription" use case builds this reply.